**The key's origin decides whose read limit is spent**

To work out which organization's 300 reads per minute a request consumes, look at where the API key came from. A key created in an organization spends that organization's limit, and a key without an organization of its own spends the parent organization's limit. This is the accounting that the Claude Enterprise Plugins API applies to any read that passes `organization_id`.